Charlotte Agentic SOAR is the orchestration component of CrowdStrike Charlotte AI, presented on the Claude Marketplace under the heading "Orchestrate your agentic security workforce." It combines the precision of security automation with the adaptability of agentic reasoning. According to the listing, structured logic ensures consistency and control, while mission-ready agents think, decide and act in real time.